# Decision guide: which Claude Opus 4.8 features need action on Claude Fable 5.2?

Teams moving Messages API code from Claude Opus 4.8 to `claude-fable-5-2` can sort four features by whether they require work.

**Does your organization have a Priority Tier commitment?** If so, plan capacity separately. Priority Tier works with Claude Opus 4.8, but Claude Fable 5.2 doesn't support it. Without a commitment, this item needs nothing from you.

**Do you use the advisor tool?** This beta tool lets the model doing the work, the executor, receive advice from an advisor model. With Claude Fable 5.2 as executor, the advisor has to be Claude Fable 5.2 or Claude Mythos 5.2, and any other choice returns a 400 error. Next, ask whether your code reads the advice. A Claude Opus 4.8 executor could use an advisor that answers in plaintext, Claude Opus 4.8 itself being one. Both permitted advisors now encrypt their advice in an `advisor_redacted_result` block, unreadable to your client, so any code that depends on the text must be removed.

**Does anything parse or show the `thinking` field?** Confirm that parsing code regards it as display text and nothing more. If you want readable summaries on Claude Fable 5.2, set `thinking.display` to `"summarized"`.

**Are some prompts shorter than 1,024 tokens?** That was the smallest cacheable length on Claude Opus 4.8. Claude Fable 5.2 lowers the prompt caching minimum to 512 tokens. No code change is required, but review prompts near the threshold, since those of 512 tokens or more can create cache entries.